`anthropic-beta: ce-plugins-2026-09-01` is a beta header that the Get Plugin Version endpoint of the Plugins API (Claude Enterprise organizations only) accepts but does not require. Leaving it out carries one condition: the request must then send the `anthropic-version` header. The call below omits the beta header and so includes the version header.

```bash
curl https://api.anthropic.com/v1/organizations/plugins/$PLUGIN_ID/versions/$VERSION \
    -H 'anthropic-version: 2026-10-21' \
    -H "Authorization: Bearer $ANTHROPIC_API_KEY"
```